Status 400 at session creation, for an agent whose definition lists `https://api.githubcopilot.com/mcp/` as an MCP server, is expected in Claude Managed Agents (beta) when the environment is `limited` and that server's host has not been permitted. Listing the host in `allowed_hosts` (Java, PHP: `allowedHosts`; C#, Go: `AllowedHosts`) satisfies the check. To skip the host check altogether, set the environment's networking option `allow_mcp_servers` to `true`.